Parking-garage occupancy reports are produced by an agent whose jobs must each run in a separate container, and the launcher is a Go program. The containers already signal when their work should stop, so the launcher must not do it too.

The Go SDK's work poller for self-hosted Claude Managed Agents is built with `environments.NewWorkPoller`. Setting `AutoStop: param.NewOpt(false)` turns off the stop signal that would otherwise follow the end of iteration.

```go
poller := environments.NewWorkPoller(ctx, client, environments.WorkPollerOptions{
    EnvironmentID:  environmentID,
    EnvironmentKey: environmentKey,
    AutoStop:       param.NewOpt(false),
})
for poller.Next() {
    item := poller.Current()
    launch(item) // the program's own container start
}
if err := poller.Err(); err != nil {
    return err
}
```

`WorkPollerOptions` also has `BlockMs`, `ReclaimOlderThanMs` and `Drain`. The `launch` function skips non-session items and passes `item.Secret` as `ANTHROPIC_WORK_SECRET`, while the environment key remains in the launcher.